**Which fields does the nutrition-label tool in Anthropic's vision cookbook pull out, and are any optional?**

None are optional. The tool in the Claude Cookbook's "Using vision with tools" recipe is called `print_nutrition_info`, and its description reads "Extracts nutrition information from an image of a nutrition label". Its `input_schema`, the part that defines what Claude fills in, declares five properties: `calories`, `total_fat`, `cholesterol`, `total_carbs` and `protein`. Every one has `"type": "integer"`, and all five appear in the required list:

```python
"required": ["calories", "total_fat", "cholesterol", "total_carbs", "protein"],
```

So the schema this Python recipe sends to the Claude API asks for five whole numbers from the label image and marks each of them as mandatory.